**Q: Where exactly should generated code validate inputs? I'd like one rule for Claude Fable 5 that also kills needless compatibility layers.**

Validate at system boundaries, the points where user input and external APIs enter your code. Inside those boundaries, Claude Fable 5 can be told to trust internal code and framework guarantees. These prompt lines cover both of your concerns:

```text
Don't add error handling, fallbacks, or validation for scenarios that cannot happen. Trust internal code and framework guarantees. Only validate at system boundaries (user input, external APIs). Don't use feature flags or backwards-compatibility shims when you can just change the code.
```

Both prohibitions are conditional. Error handling is ruled out only for scenarios that cannot happen, and flags and shims only when the code can simply be changed.